**How to watch and meter delegation in a Managed Agents multiagent session (Python SDK, beta)**

A multiagent session in Claude Managed Agents has one primary thread for the orchestrator and child threads for the workers. You can follow delegation as it happens and attribute its cost afterward. In the code, `session` is the team's session and `BETAS` is the list of betas passed on each call.

**Step 1. Follow the event stream.** Delegation appears live through three events: `thread_created`, `thread_message_sent` and `thread_message_received`.

```python
DELEGATION = ("thread_created", "thread_message_sent", "thread_message_received")

with client.beta.sessions.events.stream(session.id, betas=BETAS) as stream:
    for ev in stream:
        if any(name in ev.type for name in DELEGATION):
            print(ev.type)
        if ev.type == "session.status_idle":
            break
```

**Step 2. Read usage per thread.** Each thread has a typed cumulative `usage`, and the session's `usage` is the total for the whole team. The `list_cost.amount` value is an integer string in cents.

```python
threads = list(client.beta.sessions.threads.list(session.id, betas=BETAS))
for t in threads:
    role = "orchestrator" if t.parent_thread_id is None else "worker"
    print(role, float(t.usage.list_cost.amount) / 100)

total = client.beta.sessions.retrieve(session.id, betas=BETAS).usage.list_cost
```

**Step 3. Send thread-level usage to production telemetry.** A session total tells you what a whole job cost. Thread-level `usage` lets you attribute spend to each delegation.

**Step 4. Use the numbers to size briefs.** A brief is the assignment given to one worker. Each worker thread carries a fixed setup overhead, which puts a floor under the cost of delegating. The Claude Cookbook orchestrator-pattern authors found that dividing identical work into a larger number of narrower briefs raised their bill. Compare thread counts and per-thread costs across runs to find the granularity that works best for your workload.